When the Anthropic Terraform provider seems to ignore your Claude API profile and prints nothing about it, look at the environment. An exported credential silently beats both federation profiles and logins made with `ant auth login`, unless `profile` is set in the provider block. The variables to look for and unset in the job or shell are `ANTHROPIC_AUTH_TOKEN` and `ANTHROPIC_API_KEY`.